Dispatching Claude's calls to the correct functions takes three pieces of information: which tool was requested, with what arguments, and under which identifier. In the Claude API Python SDK these are `name`, `input` and `id`, found on blocks of type `"tool_use"` inside `response.content`. Collecting those blocks also detects parallel tool use, since two or more of them in one response indicate parallel calls.

```python
tool_uses = [block for block in response.content if block.type == "tool_use"]
print(f"Claude made {len(tool_uses)} tool calls")

for tool_use in tool_uses:
    print(tool_use.id, tool_use.name, tool_use.input)
```